Developers who want to watch Claude Code carry real coding tasks from start to finish, and to learn how to set it up on Google Cloud's Vertex AI, can find both in one on-demand technical webinar on claude.com. The session pairs live demonstrations with a tour of Claude Code's capabilities, and its stated purpose is to accelerate development workflows. Anthropic lists it under the title "Ship Code Faster with Claude Code on Vertex AI".